Understanding the format and syntax of rule files comes first when the hookify plugin creates hook rules, so Claude's opening instruction is to load a skill named `hookify:writing-rules` through the Skill tool. Skill is one of seven tools that the command permits, alongside Read, Write, AskUserQuestion, Task, Grep and TodoWrite. Both the instruction and the tool list appear in the `/hookify` command file, plugins/hookify/commands/hookify.md, in Anthropic's claude-plugins-official repository.